**Walkthrough: an essay in MagicSchool's writing feedback tool**

MagicSchool is an AI copilot for K-12 educators and students that uses Claude through the Claude Platform. Personalized student feedback is one of its main uses, alongside streamlined lesson planning and engaging content for students. Anthropic's case study on the company, a small North American education firm, describes how the writing feedback tool handles an assignment.

1. The teacher customizes the assessment criteria for that particular assignment.
2. A student uploads a draft.
3. The student receives instant, constructive feedback aligned with the teacher's expectations.
4. The student can engage with the AI about the feedback, which deepens understanding.

Founder Adeel Khan names a benefit for each side. "The student gets a low-stakes opportunity to improve their essay before turning it in," he explains. "The teacher gets higher quality essays to grade."

The tool fits MagicSchool's wider approach of helping teachers build responsible AI experiences for students. Students do not use AI to do their thinking for them. They turn to MagicSchool for early feedback on assignments, or to generate images and thought partnership that add depth to their work, and they do so under their teachers' guidance.

MagicSchool calls its commitment "human-in-the-loop" AI assistance: the Claude-powered platform handles administrative tasks, which frees educators for meaningful interactions with students. Khan states the principle this way: "AI will never replace a teacher. It's the teacher's expertise that makes a difference, and AI is the assistant."